# Network egress from a Claude Tag channel session

Claude Tag is Claude working in Slack. Each Slack thread runs in its own sandbox, and in an Anthropic-hosted environment that sandbox's outbound traffic is default-deny: a host is unreachable unless something explicitly covers it. GitHub API requests and git operations are the exception, because they take a separate route through the GitHub proxy.

Three allow layers can cover a host:

1. The allowed websites set on a credential.
2. The allowed domains that apply to the channel.
3. The network access setting of the environment that the scope's sessions run on.

Agent Proxy, the network layer between the sandbox and external hosts, compares each non-GitHub request with the rules that admins configured. One of three things then happens.

| Match | Result |
| :- | :- |
| Rule match | The credential is attached at the boundary and the request proceeds |
| Allowlist-only match (allowed domain or environment setting) | The request is sent without credentials |
| No match | The request is blocked and the host is unreachable |

The third layer does not start empty. A new environment's network access level defaults to **Limited access**, which already covers a documented set of package registries and developer hosts. An admin sets the level from the **Cloud environments** page in admin settings (https://claude.ai/admin-settings).

Together these rules bound where data can go. Since requests to every other host are blocked, data leaves an Anthropic-hosted sandbox only to hosts that an allow layer covers and to GitHub through the GitHub proxy. Admins control all three layers: the allowed websites on each credential, the allowed domains, and the environment's network access level. Which of these settings apply to pages Claude opens with its built-in fetch tool is a separate question that this passage does not cover.